**Q: Stockholm, Milan or Ireland for Claude on Bedrock? Trying to work out whether the routing choices are any different.**

All three give you Global and EU, but Milan has one option fewer than the other two. On Claude in Amazon Bedrock (`bedrock-mantle`), each of the eight `eu-` regions lists two endpoint types for the Messages API: Global, and EU, the inference profile that routes across regions within that geography. Those eight are Frankfurt, Zurich, Stockholm, Milan, Spain, Ireland, London and Paris.

Stockholm (`eu-north-1`) and Ireland (`eu-west-1`) are the only two also marked "In-region only". That label means a request can be routed directly to that single region with no inference profile. Milan (`eu-south-1`) and the remaining five regions do not have the label.